For mapping and analyzing geospatial data with Claude, the Claude marketplace lists a plugin called Felt Maps, found at claude.com/marketplace/plugins/felt-maps. The platform behind it is Felt, which the listing calls "a modern GIS platform for creating, analyzing, and sharing interactive maps." GIS stands for geographic information system.